**Which icon begins a spoken conversation in Claude on a phone**

The text input field of the Claude app for iOS and Android shows a microphone icon with a sound wave symbol beside it. To have a conversation in which you talk and Claude answers aloud, tap the sound wave symbol, pick a voice, and begin speaking. That sound wave symbol is the voice mode icon, and the spoken conversation it opens is Claude's voice mode.